Field names and types written in a Python class can determine what a Claude API response looks like. A developer who wants a description, a quantity and a unit price back writes them as attributes of a Pydantic `BaseModel`:

```python
from pydantic import BaseModel


class LineItem(BaseModel):
    description: str
    quantity: float
    unit_price: float
```

The Anthropic Python SDK accepts such a class in the role of the JSON schema that accompanies the request. Sending a schema and receiving a response that follows it is the stable Claude Platform feature called structured outputs.